`inputTransformations` is the Java and PHP name, and `InputTransformations` the C# and Go name, for the Claude API response field `input_transformations`. When a conversation switches models, for instance from Claude Fable 5.2 back to Claude Fable 5.1, the API drops thinking blocks that the new model can't read. This field lists each dropped block. It is a beta feature that depends on sending the `thinking-binding-controls-2026-08-01` beta header.